**I've done property analysis for years, and my work goes beyond plain valuations. Am I right that the governance skill in Claude's Fragua Data Spain plugin also reaches into things like senior living and demand?**

You are right. The skill is called fragua-data-spain-governance, and it guides Spanish real-estate analyses that use Fragua Data Spain, the Claude marketplace plugin offering insights from Fragua by Atlas Real Estate Analytics. Senior living and demand are both among the areas named in its marketplace description. Valuations are there too, along with comparables, cadastre, market metrics, demographics and land developments. Two further areas named beside senior living are flex living and PBSA. The description presents these as areas that the skill includes, so they should not be read as a complete list of what it covers.